# Worked Example: Extracting a Contact With the Python Claude Agent SDK

The goal is to have an agent pull contact info from a document and return it as JSON validated against a JSON Schema, a Claude Agent SDK feature called structured outputs.

**The schema.** Not every document gives an email address. Because the task might not contain that information, `email` is declared as a property but left optional, and only `name` appears in `required`.

**The program.**

```python
import asyncio
from claude_agent_sdk import query, ClaudeAgentOptions, ResultMessage

contact_schema = {
    "type": "object",
    "properties": {
        "name": {"type": "string"},
        "email": {"type": "string"},
    },
    "required": ["name"],
}


async def main():
    try:
        async for message in query(
            prompt="Extract contact info from the document",
            options=ClaudeAgentOptions(
                output_format={"type": "json_schema", "schema": contact_schema}
            ),
        ):
            if isinstance(message, ResultMessage):
                if (
                    message.subtype == "success"
                    and not message.is_error
                    and message.structured_output
                ):
                    print(message.structured_output)
                elif message.subtype == "error_max_structured_output_retries":
                    print("Could not produce valid output")
                else:
                    print("Run ended with an error or without a structured output")
    except Exception as error:
        print(f"Session ended with an error: {error}")


asyncio.run(main())
```

**Tracing the outcomes.**

- The subtype is `success`, `is_error` is false and data is present. The first branch prints the validated contact, with or without `email`.
- The subtype is `success` but `structured_output` is missing, or `is_error` is true. The `else` branch runs, since `success` alone says only that no error subtype was reported, and either condition marks the result as a failure.
- The subtype is `error_max_structured_output_retries`. The `elif` branch reports that no valid output was left.

All of these checks sit inside `isinstance(message, ResultMessage)`, because the result message is where `subtype`, `is_error` and `structured_output` are read. The `try/except` around the loop handles exceptions that `query()` raises.